**An unfamiliar permission on an older OAuth app**

A developer inherits a recipe-planning product whose customers pay for Claude usage through their own Claude organizations. Reviewing the app's registration in the Claude Console, she finds a permission named `org:billing_attribution` and wonders why it differs from the `billing:attribution` scope that she expected.

The product uses Linked billing, part of Claude Platform OAuth, which is a Beta Service on the Claude API. In Linked billing, `org:billing_attribution` is a deprecated OAuth scope. An OAuth app that was created before `billing:attribution` existed can still have it, which explains its presence on this older app.

The two names aren't interchangeable. A customer who approved only `org:billing_attribution` gets no token of their own and is billed only as the app's operator service account. She should check which scope each customer approved before she changes the app's permissions.